**Q: My laptop has Bun but no Node, and my colleague's Python box has neither. Do we both have to install Node to build evals with the Claude API skill?**

Neither of you has to install it for the eval runner. The Claude API skill's `runner-scaffold.mjs`, the starter script that runs eval cases, works with `node` or `bun`, whichever is on PATH. The two report builders do too, so Bun covers everything on your machine.

Having neither runtime is common in Python-only projects. Your colleague can write the runner in the project's own language, producing the same output files and keeping the scaffold's properties, including its harness-integrity gate. The report builders can't run on that machine, so the deliverable there becomes a markdown table computed from `results.jsonl`, along with the trace file paths.